Nadia's nightly script calls Claude Code without an interactive session and parses the JSON that comes back. On nights when background work finished late and started another turn, she needed the answer from the first turn too, and she had been thinking of scraping it from logs.

Claude Code 2.1.353, released December 18, 2026, added a field for this. The output of `claude -p --output-format json` gained `earlier_results`, which holds the answers of earlier turns when background work starts another turn.

```bash
claude -p --output-format json
```

Nadia keeps this command in her script and adds a step that reads `earlier_results` from the JSON. That field gives her the earlier answers on the nights when background work triggers an extra turn. She confirms the build machine's version with `claude --version`.